`Dockerfile.dockerignore` is the ignore file used when building the research-agent image in Anthropic's claude-cookbooks repository. It sits beside the `Dockerfile` in `claude_agent_sdk/hosting/` and has a prefixed name. Using it requires BuildKit, which is the default builder in Docker 23.0+ and Docker Desktop. On an older engine, the build should be run with this setting:

```bash
DOCKER_BUILDKIT=1
```